**Briefing: the auto permission policy in Claude Managed Agents**

Anthropic's changelog entry of September 10, 2026, titled "Claude Managed Agents can now run routine tool calls automatically," announced a new option among the permission policies for Claude Managed Agents. The entry was listed for API accounts. The new option is called the auto permission policy.

Under the auto policy, the decision about each tool call is made on the server. Whenever an agent makes a tool call, whether to an agent tool or to an MCP tool, the server evaluates that call and chooses one of three outcomes:

1. It runs the call.
2. It denies the call.
3. It pauses and waits for the user's approval.

The effect, as Anthropic describes it, is that a Claude Managed Agent can keep moving on routine work and stops for a person when the server can't decide.

The policy also leaves a record of its decisions. With auto in use, tool use events report how each call was evaluated, so a developer reading a session's events can see the evaluation for each call.

The same changelog entry described a way to handle paused calls from a terminal: version 1.32.0 of the ant CLI added `ant beta:sessions connect`, a command that follows a session live and lets the user allow or deny tool calls that are waiting.